To cut off web search and web fetch for the remainder of an `idle` session while also choosing a permission policy, a Claude Managed Agents (beta) developer needs just one toolset entry. It goes into the `tools` array of `sessions.update()`, alongside every other tool that should stay, because the array replaces the previous one entirely. Written in Python:

```python
{
    "type": "agent_toolset_20260401",
    "default_config": {"permission_policy": {"type": "auto"}},
    "configs": [
        {"name": "web_fetch", "enabled": False},
        {"name": "web_search", "enabled": False},
    ],
}
```

Each web tool is disabled by name, the policy type is `auto`, and the entry's type is `agent_toolset_20260401`.